Claude Code, Anthropic's agentic coding tool, is available in five places: the terminal, Visual Studio Code, JetBrains IDEs, the Claude Desktop app, and the web. An IDE is an integrated development environment, the editor application in which a developer writes code. Visual Studio Code and the JetBrains IDEs are the editor options, while the terminal, the Claude Desktop app, and the web are the ways to use Claude Code outside those editors.